**`disableSideloadFlags` in Claude Code cloud sessions**

`disableSideloadFlags`, a managed setting that normally makes Claude Code exit when given flags like `--mcp-config`, behaves differently in cloud sessions. The session starts, and Claude Code ignores server-delivered `--mcp-config` entries. It also ignores server-delivered mid-session MCP updates, the path behind cloud session configuration and SDK `setMcpServers()` calls that reach those sessions. Exempt entries, at startup and mid-session alike, include in-process `type: "sdk"` entries, a Claude Tag session's Slack tools and, on v2.1.301 or later, a self-hosted runner's repository tools.